**Q: I saw something called "ARAG Spain Insurance Products" in the Claude marketplace. What is it, and did ARAG build it?**

ARAG Spain Insurance Products is a connector listed in the Claude marketplace. It brings ARAG insurance into conversations with Claude, helping users discover which ARAG products in Spain may fit their needs and understand the protection those products offer in plain language. As for who is behind it, the connector is published and operated by InfiniteWatch, with ARAG's authorisation. InfiniteWatch is therefore the publisher and operator, and ARAG is the company whose insurance products the connector covers and whose authorisation it runs under.